Arjun's recipe-planning bot asks Claude to analyze the chat inside `<think>...</think>` tags before summarizing it. He stores the whole reply, so the analysis takes up space in every later request.

The traditional compaction example in the Claude Cookbook's "Session memory compaction" recipe (Anthropic Python SDK, `claude-sonnet-4-6`) strips those blocks, since session memory, the summary that replaces old messages, doesn't need them:

```python
import re

def remove_thinking_blocks(text: str) -> tuple[str, str]:
    matches = re.findall(r"<think>.*?</think>", text, flags=re.DOTALL)
    cleaned = re.sub(r"<think>.*?</think>\s*", "", text, flags=re.DOTALL).strip()
    return cleaned, "".join(matches)

self.summary, removed_text = remove_thinking_blocks(response.content[0].text)
approximate_summary_tokens = response.usage.output_tokens - round(len(removed_text) / 4)
```

Here `response` is the reply to the summary request. The last line sizes the cleaned summary by subtracting the removed text's character count divided by 4 from `output_tokens`. Arjun should treat that number as a rough estimate, not an exact count.